**Q: Can I call up the `claude-api` skill myself, and does the command need arguments?**

Yes, type `/claude-api`. That invokes the `claude-api` skill, the open-source Agent Skill that gives Claude reference material for the Messages API and Claude Managed Agents (beta). Arguments are optional, and the command accepts three forms: bare, followed by a subcommand, or followed by ordinary prose describing what you want.

```text
/claude-api
/claude-api migrate
/claude-api help me add prompt caching to this chat handler
```

The second line runs the subcommand for moving to a newer Claude model. The third is a free-form request. Manual invocation isn't tied to one tool: it works in any environment where the skill is installed.